The operator of a teleprompter app wants generated speeches to halt at either of two marker words, and the app must know which one appeared so that it can show a different closing screen. The Claude Messages API accepts custom stop strings in the `stop_sequences` parameter. When Claude emits one, generation ends, `stop_reason` (the field explaining why it stopped) is `"stop_sequence"`, and the separate `stop_sequence` field names the string that fired. With the Python SDK:

```python
client = anthropic.Anthropic()
response = client.messages.create(
    model="claude-opus-5-6",
    max_tokens=1024,
    stop_sequences=["END", "STOP"],
    messages=[{"role": "user", "content": "Write a short toast, then say END"}],
)

if response.stop_reason == "stop_sequence":
    print(f"Stopped at sequence: {response.stop_sequence}")
```

Note the spelling: the request parameter is plural, `stop_sequences`, while the response field is singular.